**400 or 404 when naming an organization**

Two status codes separate a malformed organization reference from an unreachable one on `GET /v1/organizations/connector_requests/{directory_connector_id}`. A 400 results from a value that is not a UUID and not an ID starting with `org_`. A 404 results from an organization outside the children of the key's parent organization, or from one where the beta, Claude Enterprise-only Connectors API is unavailable. Both outcomes concern the `organization_id` query parameter of the Claude API's Get Connector Request endpoint, which parent-wide `read:org_audit` or `read:compliance_org_data` keys use to read a child organization.